The guideline "CLI for the control plane, SDK for the data plane" tells a developer where a Claude API call should live. Control plane refers to agents, environments, skills, vaults and files, and data plane refers to sessions and events. The guideline does not restrict what either tool can do. The Anthropic CLI (`ant`) and the Anthropic SDKs call one and the same API, and `ant` offers a shell subcommand for each API resource, including those usually driven from application code.